**Questions and answers: running plugin evals on a shared build machine**

These answers apply to `claude plugin eval` in Claude Code v2.1.269 or later.

**What happens the first time the command meets a new plugin directory?**
If you haven't trusted the directory, Claude Code shows `Trust this plugin directory?` and loads nothing from it until you answer.

**Our plugin is one folder in a monorepo. Does a yes cover only that folder?**
No. Inside a git repository, a yes trusts the whole repository, and interactive sessions get that trust as well.

**What if the job pipes its output or uses `--json`?**
When the prompt is needed but stdin or stdout isn't a terminal, or `--json` is set, Claude Code has no way to ask. The command exits 1.

**The job exports a toolchain setting, but the plugin never sees it. Why?**
A run receives only an allowlist of variables plus those named `EVAL_*`; most of the shell environment is withheld. The allowlist includes basics such as `PATH` and locale, proxy and certificate settings, the variables that select and authenticate the model provider, and most `ANTHROPIC_*` and `CLAUDE_CODE_*` configuration. Export anything else with the prefix:

```bash
export EVAL_TOOLCHAIN=stable
claude plugin eval ./my-plugin
```

**The same suite scores differently on the build machine and on a personal laptop. Can policy explain that?**
It can. If an administrator deployed managed settings to one machine, their restrictions apply inside its eval runs, so managed and unmanaged machines can differ by that policy.